**I inherited code that calls `/iq/conversations` on Zoom's Revenue Accelerator API. A colleague says the `/iq/` paths are the old ones and `/zra/` is what we should move to. True?**

For the Accounts and Conversations tags, your colleague is right. In those two groups of the Zoom Revenue Accelerator API, every endpoint under the `/iq/` prefix is marked deprecated, and each has a counterpart under `/zra/` that is not deprecated. The Zoom plugin's endpoint inventory lists both sets, and the paths match apart from the prefix:

```
GET /iq/conversations     deprecated
GET /zra/conversations    not deprecated
```

The same pairing holds for `/iq/settings/indicators` and `/zra/settings/indicators`, and for `/iq/files` and `/zra/files`. Operation IDs often differ by more than a suffix: `listConversationsDeprecated` corresponds to `listAllConversations`.